**Customers have separate user profiles, so a storage problem stays with one customer, correct?**

No. User profiles let an issue with one end customer be isolated from the others, but storage isn't split that way. For a platform offering Enterprise Frontier Safeguards (EFS, beta) on Claude Models on Google Cloud (Google managed), all end customers in the project share one bucket and one key for each region.

Say customers A and B both send requests through your `us` region. If the `us` bucket or its encryption key becomes unavailable, both are affected. The impact stops there: it reaches every end customer who uses that bucket or key, and no one else. An end customer who needs their own bucket is a special case with different onboarding.